**`INTERVIEW_PROMPT`: refining and saving the threat model**

`INTERVIEW_PROMPT` is the second threat-modeling turn in the Claude Cookbook vulnerability detection agent (April 22, 2026, Python Claude Agent SDK). It inserts the application owner's replies from `OWNER_ANSWERS`, has the agent revise section 4 (Threats) and section 5 (Open questions), and asks for the result on disk in the target directory.

```python
INTERVIEW_PROMPT = f"""\
The application owner has now answered your open questions:
{OWNER_ANSWERS}
Refine the threat model: update likelihood and impact in section 4 using the
owner's answers, resolve every item in section 5 that the answers cover, and
add any new threats the deployment context implies. Keep the same schema, then
write the refined model to `THREAT_MODEL.md` in this directory.
"""
```